The `ant` CLI for the Claude API has a curl install script that works on macOS, Linux and WSL (Windows Subsystem for Linux):

```bash
curl -fsSL https://platform.claude.com/install/ant.sh | sh
```

Homebrew is a second route, available on macOS:

```bash
brew install anthropics/tap/ant
```

After either method, the installation is checked by asking the binary for its version:

```bash
ant --version
```